An engineer at a hotel group maintains the link between Claude and a room-inventory service. She has two different addresses and two identifiers, one pair from an old chat thread and one from a colleague's notes, and she can't tell which pair the install should use.

For an MCP tunnel in Claude Enterprise, the values to use are on the correct tunnel's own page in claude.ai. Someone with the Owner or Primary Owner role opens that page from **Organization settings > Tunnels**, at https://claude.ai/admin-settings/tunnels.

The engineer asks an Owner to open the tunnel that the install is meant to use and to read out its tunnel domain and tunnel ID. She then compares them with her configuration and edits whichever is wrong. The check is worth making against the page because the tunnel's setup component stores both values at its first run and can't check the domain itself.